Renata runs IT for a regional accounting firm. She has already scheduled a cleanup of an outdated field in the firm's Claude Desktop on 3P (third-party mode) configuration, but staff keep filing tickets about a warning in the app that they cannot act on.

The managed-configuration key for this is `disableConfigDeprecationWarnings`, shown in the app as "Hide configuration deprecation warnings". It is a boolean, available since version 1.40609.0. Turning it on hides the in-app warning that the configuration uses a deprecated field:

```json
{ "disableConfigDeprecationWarnings": true }
```

The key does not silence everything. A final reminder still shows in the 24 hours before the cut-off, so Renata's colleagues will see that last notice if the deprecated field is still in use by then. She should finish her cleanup before that day.